An intranet team at a pharmacy chain wants a "map" page for Claude Enterprise: boxes for each business, the people inside them, and the teams that cut across. So far they have drawn it by hand from screenshots that admins email in.

The Compliance API's directory endpoints supply that structure as data. They expose four things: the linked organizations, the users in each one, the roles each organization defines, and the groups with their members. A group is either a role-based access control (RBAC) group or one provisioned through SCIM (System for Cross-domain Identity Management).

The team starts at `GET /v1/compliance/organizations`, then uses each returned `uuid` on the per-organization endpoints. Calls need a Compliance Access Key (`sk-ant-api01-...`). Give it `read:compliance_org_data`, plus `read:compliance_user_data` for the user and group-member endpoints.